Telling Claude that one wait will last an hour at most takes a single property, but honoring that ceiling takes a timer in your own code. With async tools on the Claude Messages API, available on Claude Opus 4.8 and newer models, your application does the waiting when Claude calls the wait tool, and the API only passes the ceiling on to Claude. The property is `max_wait_seconds`:

```json
{ "type": "wait_20261101", "name": "wait", "max_wait_seconds": 3600 }
```

It's optional, and any whole number of seconds from `1` through `86400` is valid.